**Test plan: validating pre-warm requests before they reach the Claude Messages API (Python)**

A pre-warm request uses `max_tokens: 0` to write the prompt cache without producing output. These tests cover a helper that derives such a request from the parameters of a real `client.messages.create` call.

**Test 1: shared fields match.** The warm-up and the real call must both pass `model="claude-opus-5-6"` and the same `system=SYSTEM_PROMPT`, a list with one text block marked `"cache_control": {"type": "ephemeral"}`. Only two differences are expected: `max_tokens` is 0 in place of 1024, and the user message is `"warmup"` in place of the user's text.

**Test 2: output-implying settings are caught.** The API answers `invalid_request_error` when a zero-token request sets `stream: true`, `thinking.type: "enabled"` (extended thinking), `output_config.format` (structured outputs), or `tool_choice` as `{"type": "tool", ...}` or `{"type": "any"}`. Each asks for output that zero tokens cannot deliver.

```python
def conflicts(params: dict) -> bool:
    return (
        params.get("stream") is True
        or params.get("thinking", {}).get("type") == "enabled"
        or "format" in params.get("output_config", {})
        or params.get("tool_choice", {}).get("type") in ("tool", "any")
    )
```

**Test 3: the batch path refuses warm-ups.** Message Batches requests reject `max_tokens: 0`. Pre-warming targets time-to-first-token, which batch processing does not have as a concern, and an entry written in a batch would likely be expired by the time the follow-up request runs.

**Test 4: sequencing.** Whether the warm-up fires at application startup or on a scheduled interval, the test asserts that it has completed before the first user request is sent. At that point the system-prompt prefix is already in the cache.